Locating a particular Claude Managed Agents session in the Console takes either a search by ID or a filter on status or creation time. Both are part of the session viewer's session list, whose rows report ID, name, status, agent, tokens in/out and cost. For a multiagent session, each thread appears in a lane of its own in the timeline minimap. Only Developers and Admins can use the viewer.